A toy maker's deployment script restarts the agent stack from a shared build machine, whose shell profile exports credentials for several other projects. The developer wonders whether those settings can leak into the containers.

Three of them can. When Docker Compose runs a self-hosted Claude Managed Agents stack, it passes the values of `ANTHROPIC_BASE_URL`, `ANTHROPIC_API_KEY` and `ANTHROPIC_AUTH_TOKEN` from the terminal to the server, and the server uses them for model calls. An address or key meant for another project would then steer the agent's requests to the model.

Clearing all three is part of preparing the terminal before turning on the Files API, which is in preview on self-hosted servers:

```bash
unset ANTHROPIC_BASE_URL ANTHROPIC_API_KEY ANTHROPIC_AUTH_TOKEN
```

The line goes at the top of the script, so it runs in the same shell as the `docker compose` commands that follow.